SCIM provisioning, where a Claude Team or Enterprise organization provisions its users through an identity provider (IdP), adds a step to deleting a user's account. The user should be removed in the IdP before an Owner or Primary Owner contacts Anthropic Support to request permanent deletion of the account and data. If the user is left in the IdP, they may be provisioned again.